The `ops` tool category in the freeform breakout of Anthropic's Agent SDK workshop (anthropics/agent-sdk-workshop) uses three data files: `services.json`, `alerts.json` and `runbooks.json`. A participant who enables `ops` drops these JSON files into the breakout's data directory, `02-breakouts/freeform/data`, which starts out empty. The first file lists services with their status, the second lists alerts with their severity, and the third lists runbooks with their steps.